Claude can take on a wide range of work, according to Anthropic's product overview page. Routine jobs include updating metrics and consolidating feedback or data, while large projects include audits. Anthropic also lists first drafts and editing, briefs built from meeting notes or account records, reconciling data from different sources into a spreadsheet or dashboard, and pulling information into slides and presentations. Coding is handled separately: the page sends people with programming work to Claude Code.